`/claude-api latency-optimize` takes the question of where the time goes as its starting point, unlike an eval hill-climb (`/claude-api hillclimb`), which works from the failures an eval reveals in a Claude-powered app. The eval already in place is used to confirm that quality holds. A hill-climb's final report points to this workflow when the climb targeted neither cost nor latency and the user still cares about latency.